**Shutdown hook has about two seconds. Can I skip notifying the API?**

*No time for a round trip to the Claude Messages API when my process exits with async tool calls still running.*

You can skip it. Once you've stopped work on the conversation, closing a call is a local edit: add the `failed` `tool_result` to `messages` and save it. It takes effect the next time you send that conversation.

A live conversation is different. To end one call while the rest continues, include the `failed` result in your next request. One exception needs care: if Claude's last response has a server tool call or an MCP connector call with no result, the separate rules for requests with server tools apply, so follow those.